An exact output shape, written into the prompt, shortens the visible responses that Claude returns through the Claude API and so cuts output tokens. The technique works best when the prompt includes an example of the shape. It addresses the visible text only. Reasoning length is shortened with the effort parameter, and `max_tokens` is only a backstop that truncates a response at its limit.